**Two numbers to set in a Rust agent with long-running Claude tools**

Ten retries and 600 seconds serve different ends in a Rust program that uses async tools on the Claude Messages API. The retry count keeps a short API overload from ending the loop while a call is still running. The 600 is the longest single wait: the API tells Claude this limit, and your own code applies it, because the API measures no timeout. In the Rust SDK, the first value goes on `ClientBuilder` and the second on `WaitTool20261101`.

```rust
// wait tool
.add_tool(WaitTool20261101::new().max_wait_seconds(600))
// client
anthropic::ClientBuilder::from_env().max_retries(10).build()?
```